**Q: We had a breakdown on the floor and ran Chain 4 in Claude for Manufacturing. That should refresh the live Operations dashboard, shouldn't it?**

No. Only Chain 3 publishes the live Operations dashboard. The Operations command-center page is fed by Chain 3 nightly and by Chain 4 on a breakdown, and it carries the morning numbers, the downtime log, exceptions and the maintenance picture. Chain 4 offers the page in the conversation instead of publishing it, and the `daily-production-report` skill does the same when it is run alone. The plugin's `command-center.md` gives the reason: "two pages showing the same numbers is how a meeting ends up arguing about which is right."